**Q: Same Python package ships to VMs and App Service. Do I need two builds to fetch the Entra token for Claude API federation?**

One function covers both. `IDENTITY_ENDPOINT` is set on App Service, Functions and Container Apps. Otherwise, on VMs and VM Scale Sets, call the Azure Instance Metadata Service (IMDS).

```python
import os
import requests

AUDIENCE = "api://<APP_ID>"

def fetch_entra_token() -> str:
    if endpoint := os.environ.get("IDENTITY_ENDPOINT"):
        response = requests.get(
            endpoint,
            headers={"X-IDENTITY-HEADER": os.environ["IDENTITY_HEADER"]},
            params={"api-version": "2019-08-01", "resource": AUDIENCE},
            timeout=5,
        )
    else:
        response = requests.get(
            "http://169.254.169.254/metadata/identity/oauth2/token",
            headers={"Metadata": "true"},
            params={"api-version": "2018-02-01", "resource": AUDIENCE},
            timeout=5,
        )
    response.raise_for_status()
    return response.json()["access_token"]
```

`<APP_ID>` is the audience app registration's client ID. With several user-assigned identities on the resource, add `client_id=<IDENTITY_CLIENT_ID>` to the params to choose one.